The `icons` field of a `ResourceLink` (a pointer to a server-readable resource) is optional and inherited from `Resource` in the Model Context Protocol (MCP) schema version 2026-07-28. Typed `Icon[]`, it is a set of sized icons the client can display in a user interface. Clients that support rendering icons MUST support at least `image/png` and `image/jpeg` (and `image/jpg`). They SHOULD also support `image/svg+xml`, which is scalable but requires security precautions, and `image/webp`.